On a Helm install of a Claude Enterprise MCP tunnel with the chart's egress policy enabled, a correct route host and port may not be enough to stop `upstream connection failed` or `DNS lookup failed` lines in the proxy log. The egress policy has its own list of MCP servers, and your server has to appear in it. That list sits at the top level of the chart values, under the name `networkPolicy.egress.mcpServers`.